**Q: I assumed the TypeScript LSP plugin for Claude Code only looks at the one file I have open. Is that right?**

No, its reach is wider than a single file. The TypeScript LSP plugin, which adds a TypeScript/JavaScript language server to Claude Code, enables intelligent code navigation across your entire project. It offers three named capabilities: go-to-definition, which jumps to where a function or other symbol is defined; find references, which locates the places a symbol is used; and real-time error checking. You can still narrow a request to one file when that is what you want, for example by asking Claude to "check for type errors in this file", but the navigation and error checking are described as project-wide.